Ten years of Python, R and shell scripts keep a genomics core facility running, alongside an electronic lab notebook and a few homegrown services. Its director will not adopt an AI tool that requires rewriting all of it.

Anthropic designed Claude Science to work with what a lab has already built. Existing tools, internal APIs, ELNs (electronic lab notebooks), internal systems and bespoke pipelines connect through connectors, skills and plugins. Claude Science can read, run and build on existing Python, R and shell workflows without anything being rebuilt from scratch. Anthropic describes it as "the workbench where specialized tools work together": scientific tools, platforms and domain-specific open models can connect via plugins. The facility's scripts and specialized software can stay in use.